**`allowedEgressHosts` and its earlier name**

`allowedEgressHosts` is a configuration key for Claude Desktop on third-party (3P), and it appears in the Restricted and Locked down security profiles, two example sets of keys. The key was earlier called `coworkEgressAllowedHosts`. Two situations call for the earlier name: a deployment on a Claude apps gateway, and any Claude Desktop version before 19.28495.0. In either case, the administrator writes `coworkEgressAllowedHosts` where the profile shows `allowedEgressHosts`.